Not every refused AI use case should come with a workaround. A narrower alternative, such as keeping a human in the loop for every adverse decision, may be described only when it is genuinely true that such a version could work. What a refusal does always state is its reason: the particular red line, policy prohibition or registry entry behind it. These instructions to Claude govern the NOT APPROVED output of the use-case-triage skill, which is part of the ai-governance-legal plugin in the anthropics/claude-for-legal repository.